**The coordinator's system prompt as a hand-off plan**

The `system` prompt of a Claude Managed Agents (beta) coordinator can name each subagent, say what to send it, mark when to consult the advisor model, and give the output path. In the Claude Cookbook's sales-proposal example (May 3, 2026, default model `claude-opus-5`), the coordinator starts the researcher and pricing modeler in parallel. It runs the case-study picker only after the researcher reports, since the picker scores relevance against the researcher's priorities. A shortened form of that Python prompt string follows.

```python
system = """You assemble tailored sales proposals.
1. Send the prospect's industry and size to prospect_researcher.
2. Send the prospect's industry, size, and (once the researcher reports back) their priorities to case_study_picker.
3. Send the seat count and usage tier to pricing_modeler.
4. Before writing, consult your advisor to check the case-study picks and the pricing framing.
5. Read /mnt/user-data/product_one_pager.md, then write /mnt/session/outputs/proposal.md."""
```